# Worked example: a baseline review and its resumed follow-up

The Claude Cookbook's scheduled repository reviewer (Python Claude Agent SDK, published August 26, 2026) runs one full baseline review, then resumes that session on later runs. Two fields of `ClaudeAgentOptions` carry the pattern. `output_format` requests a reply that matches the JSON schema you supply. `resume` links the runs: it is `None` on a cold run and the previous run's session id on a scheduled follow-up.

| Setting | First run | Follow-up |
|---|---|---|
| `resume` | `None` | previous session id |
| `max_turns` | 20 | 14 |
| `max_budget_usd` | 0.25 | 0.20 |
| schema | `FIRST_REVIEW_SCHEMA` | `FOLLOW_UP_REVIEW_SCHEMA` |
| `model` | `claude-sonnet-5` | `claude-sonnet-5` |

The follow-up gets tighter caps on both turns and spend. The model is the same named one each time. Without that pin the SDK takes the environment's default model, which can change over time, while the pin holds cost and review behavior where you set them until you change it.

`FIRST_REVIEW_SCHEMA` requires `review_id`, `verdict` and `findings`. The follow-up schema is merged from it, so the shared half lives in one place:

```python
CONTINUITY_PROPERTIES = {
    "previous_review_id": {"type": "string"},
    "previous_finding_ids": {"type": "array", "items": {"type": "string"}},
    "resolved": {"type": "array", "items": {"type": "string"}},
}
FOLLOW_UP_REVIEW_SCHEMA = FIRST_REVIEW_SCHEMA | {
    "properties": FIRST_REVIEW_SCHEMA["properties"] | CONTINUITY_PROPERTIES,
    "required": [*FIRST_REVIEW_SCHEMA["required"], *CONTINUITY_PROPERTIES.keys()],
}
```

The merged schema has six required fields: `review_id`, `verdict`, `findings`, `previous_review_id`, `previous_finding_ids` and `resolved`. Either schema is passed as `output_format={"type": "json_schema", "schema": schema}`.

Run summaries show an entry named `StructuredOutput`. It comes from `output_format` rather than from the tool lists, and it only carries the reply.